A school office administrator has two hundred old replies to parents and wants Claude, through an app on Claude Platform, to draft new ones in the office's style. Her first handful of picks is a muddle: one formal letter, one chatty note and one bulleted list, all three about absences.

She is choosing examples for a prompt, meaning pairs of a message and the reply she'd want. The rule for choosing is to keep the format and tone the same in every example and vary everything else. Claude can copy anything the examples have in common, so what they share should be only what she wants repeated.

She picks again. Every reply is now a short, polite paragraph signed by the office, while the subjects differ: an absence, a lost coat, a thank-you and a question about a field trip.